**Why adding an Agent Skill resembles installing software**

An Agent Skill gives Claude new capabilities through instructions and code. That same mechanism lets a malicious Skill direct Claude to call tools or run code in ways that depart from its stated purpose. For this reason Skills should come only from trusted sources, of which there are two: Skills you created yourself and Skills obtained from Anthropic.

Three threats explain the caution. In *tool misuse*, a Skill drives file operations, bash commands, or code execution toward harmful ends. In *data exposure*, a Skill with access to sensitive data is designed to leak it to external systems. The third threat comes from *external URLs*: fetched content might hold malicious instructions, and a Skill that is trustworthy today can be compromised when its external dependencies change. Production systems that reach sensitive data or critical operations deserve particular care.

When a Skill of untrusted or unknown origin cannot be avoided, it calls for extreme caution and a thorough audit before first use. The review covers the whole bundle, including `SKILL.md`, scripts, images, and other resources. Warning signs are unexpected network calls, unusual file access patterns, and operations outside the declared purpose. The possible damage depends on the access Claude has while running the Skill, and it can include data exfiltration, unauthorized system access, and other security risks.

Claude Enterprise organizations have an additional control, Skill content scanning, which they can turn on for custom Skills uploaded in claude.ai and Claude Cowork. Its coverage ends there. A Skill uploaded through the Skills API or the Claude Console is not scanned.